A support engineer named Tomasz pulls a long-running session and finds that it opens with an empty message, then picks up partway through a task. He suspects that his script dropped the early turns.

His script is fine. The Claude Compliance API endpoint `GET /v1/compliance/apps/sessions/local/{local_session_id}/messages` enforces retention at read time. Turns at or before the child organization's retention boundary, the cutoff set by its retention period, are never returned. When a session straddles that boundary, one leading placeholder stands in for all of the older turns:

```json
{
  "content": [],
  "provenance": {
    "type": "content_unavailable",
    "reason": "retention_elapsed"
  }
}
```

There is a single placeholder however many turns aged out. Tomasz can check `provenance.reason` for `retention_elapsed` and display a note that earlier turns lie past the retention boundary.